Before connecting her team's work tracker to an AI assistant, Mei, an operations lead at a logistics firm, asks two things. Could the assistant see projects that she herself cannot open? And could it change items she never mentioned?

The listing for the Astravue App in the Claude marketplace addresses both. It states that every request runs with the user's own Astravue permissions, "so Claude sees exactly what you see — nothing more." If Mei has no access to a project in Astravue, then by that account Claude has none through her requests either. On changes, the listing says that write actions are explicit and scoped to the work items the user names. When Mei asks for an update to a particular task, the write is limited to that named item.